**I run our observability stack. How does usage data from Claude Code get to me if we adopt the Claude apps gateway, and who decides how long it's kept?**

You decide the retention. For every request, the Claude Code client stamps a usage metric, and the Claude apps gateway relays it over the OTLP telemetry protocol to a collector, the service that receives the metrics. You configure and operate that collector, it lives in your network, and the data is kept on your retention schedule. The gateway reports usage per user, and per-user cost attribution is one of the capabilities Anthropic lists for it.